**Q: I'm reworking a skill I already have. What does skill-creator compare my new version against?**

It compares against the old version. In the skill-creator skill from Anthropic's `anthropics/claude-plugins-official` repository, the baseline, meaning the comparison run on the same prompt, depends on context.

When improving an existing skill, Claude snapshots it before editing:

```
cp -r <skill-path> <workspace>/skill-snapshot/
```

The baseline subagent is then pointed at that snapshot and saves its results to `old_skill/outputs/`. Creating a new skill works differently. There the baseline uses no skill at all: it gets the same prompt with no skill path and saves to `without_skill/outputs/`.